**Q: Two quick ones. Is there a native Claude Code build for my Windows ARM laptop? And why can't I start `claude` from inside a running Claude Code session?**

Both answers trace to Claude Code 2.1.41, released February 13, 2026. That version added native binary support for Windows ARM64, identified as `win32-arm64`, so your laptop's platform has had a native binary since then. The same release added a guard against launching Claude Code inside another Claude Code session. If a nested launch gets stopped on 2.1.41, you are meeting that intentional guard and not a broken installation. Start the second instance from outside the existing session instead.